**My scheduling software has a really clean, well-documented REST API. I assume Claude's Small Business plugin will just write a custom connector against it?**

No. The build-connector skill in Anthropic's Small Business plugin has no direct-API build path, and it tells Claude not to hand-build a connector even when the REST API is clean and documented. The reasoning is about upkeep: custom code becomes the business's to maintain, including token plumbing, rate limits and silent vendor changes, and the skill assumes nobody at the business will maintain it. Claude looks in the Claude connector directory first. When the directory has nothing for your tool, the build path is Zapier.